If an interim analysis might change a trial's sample size, the protocol is expected to discuss the statistical algorithm that will be used to evaluate the results. The criteria for triggering an interim review of safety, efficacy and futility should likewise be set out in advance, as far as that is possible. Section 9.4.6 of the FDA clinical protocol template, an asset of the clinical-trial-protocol skill in Anthropic's anthropics/healthcare repository, gives both instructions.